Reusing an automation depends on knowing which processes it suits. To answer that question, a team at MVB Bank can be guided through mapping its process, shown where the process could improve, and given recommendations from the technology and digital workers (reusable automations) the bank already has. The tool that does this is a second digital worker that MVB built for the purpose, as Anthropic's case study reports.